The enforce-voice command in Tribe AI's Brand Voice plugin for Claude Cowork ends with three steps that follow generating and validating the content. Claude presents the content together with a brief explanation of the brand choices it made. It then notes any open questions from the guidelines that affect this particular content. Finally, it offers to refine the piece based on the user's feedback.